An unexpected permission value on a custom tool call stops the TypeScript reference loop for Claude Managed Agents (beta): the tool stays unexecuted, an error is raised and the process exits. The recognized values behave as follows. With `ask`, the user is prompted, whatever the tool type. With `allow`, execution happens only for an `agent.custom_tool_use` event. With `deny` or `closed`, or for a built-in or MCP call outside `ask`, the client does nothing. The value comes from `states.get(call.id) ?? call.evaluated_permission`, where `states` holds decisions and closures learned from session events.